**Two clocks on a Claude for Manufacturing live dashboard**

A live dashboard header in the Claude for Manufacturing artifact style guide carries two clocks where an ordinary artifact has a single "Generated" line. "Updated" gives the time this version was published, and "data as of" gives the freshness of the data underneath. The two times differ. According to the guide, a reader needs both to tell whether a stale number is the run's fault or the export's.

```html
<p class="meta">Fairview Plant · Updated Sep 1, 2026 04:12 · data as of Sep 1, 2026 03:52</p>
```